A product designer connected her calendar and email to Claude and asked it to pull background for a planning meeting. A teammate later mentioned a discussion that the results never showed, and it turned out her account had no access to it.

This is how individual connections work in the Claude app. When tools such as calendar and email are connected one by one, Claude searches only what her own account can access in those tools. For searching across the organization's tools in one place, such as team documents in SharePoint or company-wide Slack channels, she can look in the sidebar for a project named "Ask [Your Company Name]", which an admin sets up. Results there also follow her own permissions in each tool, except for a custom connector set up with a shared credential.